The top-level `events` capability comes from prototype implementations of the design sketch that preceded SEP-3415, the Model Context Protocol (MCP) Events extension created 2026-10-05. At least one deployed client reads it, but the key is not part of the extension. Implementations written against the sketch migrate to the `extensions` entry used in capability negotiation. Methods and payloads otherwise match the sketch, with two exceptions: the error code numbers, and the `resultType` field that protocol revision `2026-07-28` requires on results.